"AI slop" is what users call the generic patterns that can appear in generated front ends. Teams working with earlier Claude models were advised by Anthropic to counter it with a lengthier prompt snippet, the one in the frontend-design skill. A newer model reduces that burden, producing distinctive and creative front ends from more minimal guidance. That model is Claude Opus 4.8, which requires less frontend design prompting than its predecessors.